An admin script for Claude Managed Agents might show all environments, open one for a closer look, and then archive or delete it. Only the first of those four actions can run without an ID, and the other three each take an environment ID, which begins with `env_`. Ruby groups all four as `list`, `retrieve`, `archive` and `delete` in the beta namespace `client.beta.environments`.

```ruby
all_envs = client.beta.environments.list                  # no arguments
one_env = client.beta.environments.retrieve(environment.id) # by ID
```